Code execution on the Claude API is a server-side tool, and the container it uses has a stated set of resources. The container is isolated and provides 1 CPU, 5 GiB of RAM and 5 GiB of disk. Its Python version is 3.11, and data science libraries are already installed. Those figures describe the environment on Anthropic's infrastructure where Claude's code runs, not the developer's own machine.